**Is there a switch somewhere to flip our current Anthropic organization over to Claude Platform on AWS?**

There isn't one. An existing Anthropic organization can't be converted. Signing up for Claude Platform on AWS creates a new Anthropic organization, and that new one is what you use on the platform.

Teams arriving from Amazon Bedrock often find this step unfamiliar, because neither Bedrock integration involves it: `bedrock-mantle` (the Messages API on Bedrock) and `bedrock-runtime` (the InvokeModel and Converse APIs) both work with no Anthropic organization. So whether you come from Bedrock with nothing or already hold an organization with Anthropic, sign-up leaves you with a freshly created one.